**Why a Claude Code stream still aborts with the body idle timeout off**

Turning off the body idle timeout removes just one of the four timers that Claude Code uses to abort a quiet streaming response. The event-level watchdog and the byte-level watchdog keep running on their own, so a pause beyond their thresholds requires raising them (for example with `CLAUDE_STREAM_IDLE_TIMEOUT_MS`) or disabling them. The switch for the body idle timeout itself is `API_FORCE_IDLE_TIMEOUT`: `0` disables it, while `1` applies it to all providers, including those it skips by default, such as the direct Anthropic API.

```bash
export API_FORCE_IDLE_TIMEOUT=0
export CLAUDE_STREAM_IDLE_TIMEOUT_MS=900000
```